**End customers (definition)**

"End customers" is the term for your own customers in the requirements that apply when you offer them Enterprise Frontier Safeguards (EFS) on Claude. Most of those requirements depend on whether an offering is promptable or non-promptable, including which end customers you can serve with EFS and how many user profiles you need. The rule on keeping end customers apart from your internal organization applies to both kinds of offering.